**Q: My slash command takes a file path, and a bare "not found" message isn't helping anyone. What would a better one say?**

For Claude Code slash commands, the error-message template in the plugin-dev plugin's command-development skill (`documentation-patterns.md`, in Anthropic's claude-plugins-official repository) tests the first argument with `[ ! -f "$1" ]` and reports the path it was given. It follows with COMMON CAUSES: a typo in the path, a deleted or moved file, or insufficient permissions. SUGGESTIONS then tell the user to check the spelling, verify that the file exists and check its permissions.

```markdown
if [ ! -f "$1" ]; then
  ❌ ERROR: File not found: $1

  The specified file does not exist or is not accessible.

  COMMON CAUSES:
  1. Typo in file path
  2. File was deleted or moved
  3. Insufficient permissions

  SUGGESTIONS:
  - Check spelling: $1
  - Verify file exists: ls -la $(dirname "$1")
  - Check permissions: ls -l "$1"

  Exit.
fi
```